**We marked a failing automatic control as Completed. I expected the Compliance API to rate it `passed`, the way it does for accepted risks. What will it really return?**

With the check failing and a Completed attestation in effect, the Security posture endpoint returns:

```json
"status": "failed",
"rating": "failed",
"attestation": null
```

The status is `failed` even where the check by itself would give `review`. The Security posture page shows that same control as Passed, so the two views disagree.

A Failed (`control_failed`) attestation in effect is hidden too. It makes a manual control `failed`, and it does the same to an automatic control whose check passes, with `attestation` set to `null` in both cases.